**What do we gain or lose in fallback support by moving from Amazon Bedrock to bedrock-runtime?**

*I need a diff, not two lists to squint at.*

For client-side fallback, the SDK middleware that retries refused requests on other models, the move gains four models and loses one. Amazon Bedrock (bedrock-runtime) adds Claude Fable 5.2, Claude Mythos 5.2, Claude Opus 5.6 and Claude Sonnet 5.6. It drops Claude Mythos 5, which of the two options only Amazon Bedrock supports. Seven models are unaffected because both options list them: Claude Fable 5.1, Mythos 5.1, Fable 5, Opus 5.5, Opus 5, Sonnet 5.5 and Haiku 5.5. On either option, support is in beta and limited to the Messages API.